**`tool_choice` values on a model without forced tool use**

`tool_choice` is the Claude API parameter that governs tool selection, and some Claude models accept only two of its types: `auto`, which is the default, and `none`. The forcing types, `{"type": "any"}` and `{"type": "tool", "name": "..."}`, get a 400 `invalid_request_error` on those models:

```text
tool_choice: type "tool" and "any" are not supported for this model.
```

The token counting endpoint rejects the same values for the same models.